Fred is the Fireflies AI assistant, and it comes with the Fireflies connector for Claude. For bigger jobs Claude can hand Fred a question or a task, and Fred does the work itself. Two conditions apply: the user must keep the Fred permissions checked when connecting in order to use Fred, and Fred sessions can use the user's AI credits.